A trainer preparing a session for junior analysts notices that some features of Anthropic's financial services plugins start only when he types something, while others come into play unprompted. He needs a clear way to explain the difference.

The plugins in the anthropics/financial-services repository have two kinds of markdown file behind this. Files matching `commands/*.md` define slash commands, which a person invokes in this form:

```
/plugin:command-name
```

Files matching `skills/*/SKILL.md` define skills, each holding detailed knowledge and workflows for a specific task. Skills are invoked automatically when their trigger conditions match, so nobody needs to type a name to start one. For the session, he can show the analysts a plugin's `commands/` folder for what they call directly and its `skills/` folder for what activates when the task matches.